Months ago, Gareth added the allow rule `Bash(curl *)` so that Claude Code would stop asking about API checks on his web shop. Today a `curl` command failed inside the Bash sandbox, Claude retried it outside, and Gareth saw no prompt, although his permission mode normally asks before an unsandboxed command runs.

With Bash sandboxing on, some unsandboxed commands can skip approval. Unsandboxed retries and excluded commands, meaning commands he has excluded from the sandbox, can skip it when they match an allow rule such as `Bash(curl *)`. Read-only excluded commands can skip it as well. In `acceptEdits` mode, so can excluded filesystem commands such as `mkdir` and `touch`.

These are examples rather than a full list. Gareth reviews his allow rules and exclusions together, since a broad rule can also cover commands running outside the sandbox.